A graduate student wants her trip-planning demo to try a model that the picker doesn't offer. She sends a request naming it, and the server turns it down.

In the road trip planner quickstart, found at `managed-agents/roadtrip-planner` in anthropics/claude-quickstarts, the refusal is a 400 with this message:

```
model must be one of: ...
```

The cause is that the request named a model absent from `src/lib/models.ts`. That file holds the app's model list, and both the picker in the interface and the server's check read from it. Because they share one list, a single edit covers both: she adds the model to the list in `src/lib/models.ts`, and the picker and the check then work from the same updated entries.